Category scores that did not sum to 1.0 came back when `claude-haiku-5-5` classified a sentence about a quantum computing breakthrough: Technology 0.95, Business 0.3, Politics 0.02, Sports 0.01 and Entertainment 0.02. The model scored all five candidate categories instead of returning only the top one. This output appears in the Claude Cookbook recipe on extracting structured JSON with tool use (April 3, 2024), which is written with the Anthropic Python SDK, as the `categories` array of the `print_classification` tool.